Check the key's scopes first when a request for an organization's enforced settings is refused as forbidden. If the Compliance Access Key holds nothing but `read:compliance_org_settings`, it carries a retired scope that no longer grants access, so replace it with a newly created key that has `read:compliance_org_data`. Any other key missing `read:compliance_org_data` is turned away too. In both cases the effective organization settings endpoint of Anthropic's Compliance API answers with 403 Forbidden.